The "Log Out" button in the Account section of Claude's settings logs you out of all active Claude sessions. To reach it, open claude.ai in a web browser and sign in. Click your initials in the lower left corner, select "Settings" from the menu, and navigate to "Account". Click "Log Out" and confirm your choice when prompted. The Claude mobile apps for iOS and Android don't currently have this option.